CodeRabbit, the code review platform powered by Claude, lets a team set consistent quality standards through custom pre-merge checks and code guidelines. These enforce the team's bar automatically. According to the product's Claude Marketplace listing, the enforcement applies both to code written by humans and to code written by agents.